Claude Sonnet 5.6's system card covers two subjects: the safety evaluations for the model and the deployment decisions made about it. Anthropic publishes the card on anthropic.com at https://www.anthropic.com/document/claude-opus-5-6-sonnet-5-6-system-card. It is a separate resource from the launch announcement and from developer material such as the migration guide or the prompting guide for `claude-sonnet-5-6`, the model released on December 21, 2026.